A business school student is writing a case on corporate transformation and needs the exact term that Rakuten uses for rebuilding itself around artificial intelligence, along with what the term covers.

The word is "AI-nization." It is Rakuten's name for its company-wide effort to infuse AI into everything it does for three groups: customers, business partners, and employees. Anthropic's July 20, 2026 article about Rakuten describes the company as remaking itself around AI under this project name.

For a concrete illustration, the student can use the deployment reported alongside it. When Claude Managed Agents arrived, Rakuten put agents into product, sales, marketing, and finance inside a week. The definition matters for the case because AI-nization spans the whole company and all three audiences, so describing it as an engineering program alone would understate its scope.